**One set of review rules for forty repositories**

Kofi administers a GitHub organization and has been copying the same review rules into each repository by hand, where they drift apart. A Claude Approvals organization policy replaces the copies with one policy file, kept in a single config repository, that applies the same rules across the organization.

He creates a repository named `claude-config` and installs the Claude GitHub App on all of the organization's repositories, because the rules apply only in repositories that have the App installed. After protecting the default branch of `claude-config`, he writes the rules there in `.claude/approvals.yml`, starting each `paths` pattern with `org:` and a repository name or wildcard, as in `"org:*/src/**"`. Then he merges the file into that default branch.

Care is needed at that step: an invalid file makes the **Claude Approvals** check fail in his other repositories too.